The developer of a real-estate listing generator keeps a spreadsheet in which he tallies calls to Claude and guesses the month's spending. His company uses Claude Platform on AWS, the Anthropic-operated Claude API that is accessed and billed through an AWS account. His manager wants a proper view of consumption.

The Claude Console at platform.claude.com provides it. Customers of Claude Platform on AWS can view their usage, their cost and their workspaces there, and the Console also offers quota visibility and usage analytics.

The sign-in route is the detail to remember: on this platform, he gets into the Claude Console through the AWS Console. Once signed in that way, he can read usage and cost figures and drop the spreadsheet estimates. Changes to the subscription and billing themselves are managed in AWS Marketplace.